**If I change the storage bucket for one region of my Google Cloud project, do I have to resend the settings for every other region too?**

No. In the Claude API's beta Organization endpoints, the Update Google-Managed Project Data Controls call leaves alone whatever you omit: controls and regions missing from the request stay as they are.

```
POST /v1/organizations/providers/google/projects/{project_number}/data_controls
```

The endpoint makes two kinds of change. It can switch a control on or off, and it can change the key or bucket set for a given region. These data controls are the encryption keys and storage buckets a Google Cloud project uses for Claude on Google Cloud's Agent Platform. To move one region to a different bucket, include only that region.